**My nightly job treats every 503 and 504 from the Compliance API's Security posture results endpoint the same way. Should it?**

It should distinguish two cases on `GET /v1/compliance/organizations/{organization_id}/security_posture`, using `error.details.error_code`.

When a 503 `overloaded_error` carries the code `posture_evaluation_failed`, the result could not be produced. Wait for `retry-after` and then try again. If the same error comes back for one organization on later runs, contact Anthropic support, and do so once.

When a 503 has no `error_code`, or the response is a 504 `timeout_error`, the failure is temporary. Retry those requests with exponential backoff, lengthening the wait after each attempt.